**We used prefill for three jobs: forcing a format, skipping intros, and avoiding needless refusals. What replaces each on Claude Sonnet 5.6?**

Claude Sonnet 5.6 answers a prefilled final assistant turn with a 400 error, so each job needs its own substitute in the Messages API:

- **Output format:** Switch to structured outputs, and update your schema keywords and response handling to match. If the task is classification, tools with enum fields are an alternative.
- **Preambles:** Use the system prompt to request a direct answer.
- **Unwanted refusals:** Write clear instructions in the user message, which is usually sufficient.

In all three cases the conversation has to end with a user message. This applies when you migrate from Claude Sonnet 4.5, Sonnet 4 or Haiku 4.5.